**So Zapier asked Claude Cowork to find operational bottlenecks in engineering. What came back, and couldn't an ordinary chatbot have managed it?**

The output was an interactive dashboard with a quantified breakdown of inefficiencies, according to Larisa Cavallaro, the Zapier AI Automation Engineer who ran the analysis. It covered team-by-team efficiency analyses, cross-functional friction points, and hidden productivity drains that Zapier had not surfaced on its own. On the comparison, Cavallaro said that in most AI chat tools you would query Slack, then query Databricks, then manually stitch the results together, whereas "Cowork can do all of that in a single pass." She added that the underlying data was rich enough to support increasingly granular follow-ups.